Handing a task to Claude from Slack while carrying on with other work starts with a tag: a person mentions @Claude and delegates the job. The condition is that Claude has been given access to that channel, and once it has, anyone in the channel can do this. This delegation is part of Claude Tag, the beta that Anthropic announced for Team and Enterprise customers on June 23, 2026.